A small game studio keeps an old mail relay for build notifications, and its tools engineer pointed the studio's self-hosted Managed Agents server at it. The goal was email from risk detection, the feature that reviews agent sessions and reports new high-risk ones. The server log shows this text:

```
the server does not offer the upgrade
```

The upgrade in question is STARTTLS, which switches a mail connection to TLS encryption after it opens. To clear the error, use a mail server or a port that offers STARTTLS, changing `mail.host` or `mail.port` to match. Port 465 is no way around it, because that value raises its own error, whose fix is port `587`. The `check-mail` command shows these mail errors too. Restart the Managed Agents server after the change.